`terraform apply -replace` is one way, with Anthropic's Terraform provider, to end up with an enabled telemetry destination (an OpenTelemetry OTLP/HTTP endpoint that receives spans) after the API has disabled one. The command carries a risk: it deletes the old destination first. If the API then refuses the new destination, export stops. The Console or the API can enable the existing destination again.

```sh
terraform apply -replace
```